A wedding photographer has installed a business plugin for Claude but has not linked any of her accounts. She asks whether her marketing is working and half expects to be told to come back after setup.

Anthropic's growth-pulse skill, from the Small Business plugin, covers her case with a direct statement: "Zero connectors is a supported path." Connectors are live links to tools such as a CRM (customer relationship management system) or a payment processor, and the skill can run with none of them.

In that situation Claude is instructed to ask for exports. The examples given are a CRM deal export, a sales report and an ads performance CSV. From those files Claude builds the same pulse, the one-page growth report, that it would build from live data. The skill tells Claude to say this plainly rather than stalling.